`model`, as returned in the response to one smoke case, identifies what actually served an eval's requests. The `/claude-api hillclimb` workflow for Claude-powered apps reads that field before round 1 and does not accept the model named in the app's config as evidence. The reason is silent server-side substitution: if a different model answered without notice, every comparison made in the eval is invalid.